**Q: My shell profile already exports `ANTHROPIC_API_KEY`. I figured I'd just add the sign-on token alongside it before pausing an agent on our self-hosted Claude Managed Agents server. Fine?**

No. In a terminal that uses a single sign-on token, `ANTHROPIC_API_KEY` has to be unset, and the token goes in `ANTHROPIC_AUTH_TOKEN`:

```bash
unset ANTHROPIC_API_KEY
export ANTHROPIC_AUTH_TOKEN="<your token>"
```

That terminal must also point at your self-hosted server. The pause request is addressed to `$ANTHROPIC_BASE_URL/v1/agents/{agent_id}/pause`, so check that `ANTHROPIC_BASE_URL` refers to your own server and not to `https://api.anthropic.com`. A request sent to the latter would hand your token to Anthropic. With the variables set, authenticate with `Authorization: Bearer $ANTHROPIC_AUTH_TOKEN` and leave out the `x-api-key` header.